Requests that keep failing with a 400 approval error in a workspace with Enterprise Frontier Safeguards (EFS) on call for a look at two feature states. Refusals that persist a few minutes after both turn `active` go to the Anthropic account team. A state that remains `inactive` after a few minutes points to the inactive-feature fix, which asks whether the platform held only the zero data retention (ZDR) terms when it marked the customer. `storage_not_approved` is one such error code, and the two features are `storage` and `human_review_exemption`.